The install step in Jonas's pipeline finishes cleanly, but the later line that calls `claude` can't find the program. The hobbyist game developer has rerun the job three times, suspecting a failed download.

The likely cause is a missing PATH line. In the `node:24-alpine3.21` image used by the Amazon Bedrock job example for Claude Code GitLab CI/CD (beta, maintained by GitLab), the installer places `claude` in `~/.local/bin`, and that directory isn't on PATH. The example's `before_script` begins like this:

```yaml
before_script:
  - apk add --no-cache bash curl jq git aws-cli
  - curl -fsSL https://claude.ai/install.sh | bash
  - export PATH="$HOME/.local/bin:$PATH"
```

The first command installs the tools, including `jq` and `aws-cli` for fetching temporary AWS credentials. The second installs Claude Code, and the third, which Jonas has to add after it, makes the `claude` command reachable.